Check 1, "exact impact", is the core check of tres-rollup-review, a skill in the TRES Finance plugin for Claude Code, and it is always run. It obtains the ground-truth number of sub-transactions that a rollup rule matches by calling this GraphQL query:

```graphql
subTransactionRollupRulePreview(rule: $rule, startDate: $startDate, endDate: $endDate, interval: $interval) {
  subTransactionCount
  transactionCount
}
```

The query executes the engine's real `query_sub_transactions`, applying all of the rule's filters server-side. Claude therefore does not have to rebuild those filters by hand.